**Q: Smallest possible code change to get prompt caching in Python?**

One extra argument. Add `cache_control={"type": "ephemeral"}` at the top level of `client.messages.create(...)` in the Anthropic Python SDK, on the same level as `model`, `max_tokens`, `system` and `messages`:

```python
response = client.messages.create(
    model="claude-opus-5-6",
    max_tokens=16000,
    cache_control={"type": "ephemeral"},
    system=large_document_text,
    messages=[{"role": "user", "content": "Summarize the key points"}]
)
```

This is called automatic caching, and it is the simplest way to switch the feature on: the Claude API caches the last cacheable block of the request. It pays off when context such as `large_document_text` is sent repeatedly. Expect the first request at full cost, with later ones cheaper for the cached portion at a rate that depends on the model.